**Questions and Answers on the Supabase Connector for Claude**

*What is the connector for?*
It allows Supabase projects to be managed directly through Claude. Its listing in the Claude marketplace names three areas of coverage: databases, authentication, and storage.

*Which kind of database does it query?*
PostgreSQL. The listing states that Claude, through the connector, can execute SQL queries on PostgreSQL databases.

*Is it limited to running queries?*
No. Table schemas, meaning the definitions of tables and their columns, can be designed and modified as well. The listing also says that the connector can deploy serverless edge functions and configure user authentication.

*How does Claude look up organizations and projects?*
A tool is a named operation that the connector gives Claude. For organizations, the tools are `list_organizations` and `get_organization`. For projects, the counterparts are `list_projects` and `get_project`, and there is also `get_project_url`.

*Are there tools for starting or pausing a project?*
Yes. Three project tools are named for those actions: `create_project`, `pause_project` and `restore_project`.

*Does anything in the tool list deal with cost?*
Two tools do, `get_cost` and `confirm_cost`. In the marketplace listing they appear directly after `get_project` and just before `create_project`.

*How is the connector added?*
The Supabase listing carries an "Add to Claude" link, which opens in a new tab.